Consider a Claude support bot whose tool definitions rarely change, whose product notes are refreshed daily and whose conversation changes every turn. A single top-level `cache_control` field, which is automatic caching, leaves the cache position to the system. To determine exactly what is cached in sections that update at different rates, the developer puts `cache_control` straight onto individual content blocks. The Messages API calls these markers explicit cache breakpoints.